**I follow my Claude Code session from my phone, and it used to go silent during compaction or lose the connection without my noticing. Has any of that improved?**

Several Remote Control changes in Claude Code 2.1.224 address this. Attached web and mobile clients now see compaction progress and the boundary after compaction, where there used to be a silent pause. A `/clear` reset also reaches attached clients. Connection failures, which once appeared only as an 8-second toast, now show a persistent indicator with details and a reconnect shortcut. Finally, when a fresh session is created after compaction or `/resume`, Remote Control archives the stale server session so that a dead one isn't left in the list.